**Q: New to this. What's the difference between the session count and the message count, and why is the session count sometimes empty?**

They measure different things in the Get Project Usage response (`GET /v1/organizations/analytics/projects`, a beta Claude API endpoint for Claude Enterprise organizations with a `read:analytics` key).

`distinct_session_count` is the number of sessions that made at least one request to Claude, where a session is the project chat or a thread. A failed or cancelled request counts only if its list price is above zero. The field is null on aggregated rows where a distinct count cannot be computed, so null doesn't mean zero sessions.

`message_count` is the number of messages users sent in the project on the requested day.